**What an activated skill looks like to the model**

In the Agent Skills standard, each skill has a `SKILL.md` file made of YAML frontmatter followed by markdown instructions. Activation is the moment an agent delivers those instructions into the conversation. Anyone adding Agent Skills support to an agent must decide how much of the file to deliver, and there are two choices: the entire file, or the markdown body alone. Either one works in practice.

*Full file.* With file-read activation, the model opens `SKILL.md` using its ordinary file-read tool, so it naturally sees the raw file, frontmatter included. A dedicated activation tool, such as `activate_skill`, may also return the whole file. Keeping the frontmatter can help, because some fields matter at activation time. The `compatibility` field, for instance, records environment requirements that could inform how the model carries out the instructions.

*Body only.* Most existing implementations that have a dedicated activation tool remove the frontmatter. The harness, meaning the agent software around the model, extracts `name` and `description` during discovery, then parses out the YAML and returns just the markdown.

A dedicated tool can also enclose its result in identifying tags:

```xml
<skill_content name="pdf-processing">
# PDF Processing

[rest of SKILL.md body]

Skill directory: /home/user/.agents/skills/pdf-processing
Relative paths in this skill are relative to the skill directory.

<skill_resources>
  <file>scripts/extract.py</file>
  <file>scripts/merge.py</file>
  <file>references/pdf-spec-summary.md</file>
</skill_resources>
</skill_content>
```

This wrapper carries four things: the instructions, the location of the skill directory, a note on how relative paths resolve, and the names of the bundled files.